A rep finds a promising buyer through a web search, likes the draft Claude wrote, and says to send it. The person isn't yet saved in his company's Common Room workspace.

Under the Common Room plugin's compose-outreach skill, the first enrollment check is whether the contact is saved, because enrollment in a sequence needs a Common Room contact ID. If the target came from web search or from Prospector, one of Common Room's sources of contact data, Claude offers to save them first with commonroom_create_object.

The skill frames this as an offer, so the rep decides whether the person is saved. The ID is used later in the process, when Claude calls commonroom_enroll_in_sequence with contactIds. Once the contact is saved, Claude moves on to picking the sequence.